Halving the token bill is possible for a workload that can be submitted as a batch. A job with 10 million input tokens and 2 million output tokens costs $80 plus $80 at base rates of $8 and $40 per million tokens, or $160 in all. The Batch API takes 50% off both parts, leaving $80. Those base rates belong to Claude Mythos 5.2, available to verified organizations, and they match the rates of Claude Fable 5.2.